A translation agency is retiring one of its Terraform repositories, yet the project managers still use Claude daily in their quoting Slack channel. The developer's plan was simply to delete the relevant blocks and apply.

With Claude Tag (beta, Claude Enterprise organizations only), deleting blocks destroys resources. For `anthropic_beta_claude_tag_slack_channel`, that permanently removes the channel with its sessions and memory. For `anthropic_beta_claude_tag_bundle_target`, the resource that attaches a Bundle to a channel or workspace, it detaches the Bundle.

To let go of either resource and leave it working, write a Terraform `removed` block for it. A second method works too, and its order matters: run `terraform state rm` on the resource, and delete the block only afterward. The channel's `deletion_protection` argument blocks neither method, so it can stay `true`.